**Revocation and open event streams**

Revocation of a credential on self-hosted Claude Managed Agents doesn't always close the event streams opened with it. Streams from a leaked key or a leaked worker token can remain open until the servers are restarted. A stream from a single sign-on token behaves differently, ending a minute after that token expires. Before restarting, note that a server without a database is erased by a restart.